The time when a Slack channel was set up for Claude Tag is tied to the channel's `slch_` identifier: while `id` stays the same, the timestamp stays the same too. The route used to set the channel up makes no difference to what is recorded. Terraform users of Anthropic's public beta provider read this time from the `anthropic_beta_claude_tag_slack_channel` data source, in the read-only attribute `created_at`.

```hcl
locals {
  set_up_time = data.anthropic_beta_claude_tag_slack_channel.example.created_at
}
```